After deleting half of the prompt for a warehouse inventory assistant built on the Claude API, a developer tries two questions, finds the replies snappy, and drafts a commit message that says "faster responses".

By the ground rules of `/claude-api latency-optimize`, that claim is premature. A shorter or cleaner prompt is a proposal until two things are shown on this workload: the project's eval shows that quality held, and a measurement shows that the wait fell. No change counts as safe or unable to alter answers until the eval says so.

To measure it, the developer times the old prompt beside the new one in a single run, on the same tasks, from the same client. An earlier number won't do, because latency varies with traffic load and time of day. A difference inside the noise is reported as "can't tell". With no eval, timings are labeled "quality not checked".